**Q: The `file` command only reads things, so Claude Code always runs it without asking, doesn't it? I'm also puzzled by a new prompt on some `docker` commands.**

Not always. Claude Code 2.1.214 made `file` commands that use `-m`/`--magic-file` or `-f`/`--files-from` require permission instead of being auto-allowed as read-only.

The same release likely explains the `docker` prompt. It added permission prompts for `docker` commands carrying daemon-redirect flags, which are `--url`, `--connection`, `--identity` and Podman's remote mode. The Podman `docker` shim is included. Such commands previously ran without a prompt, so seeing one after an update to 2.1.214 or later is the intended behavior.